**Q: I thought Claude's structured outputs ignored anything finer than "string". Do I really have to regex-check IDs and links myself?**

For those two cases the schema can carry the requirement. Structured outputs, which hold Claude's response to a JSON schema, support ten string formats:

- Time values: `date-time`, `date`, `time`, `duration`
- Addresses: `email`, `hostname`, `uri`, `ipv4`, `ipv6`
- Identifiers: `uuid`

So a link fits `uri`, and an ID fits `uuid` if that is the kind of ID you use. String length is a different matter: `minLength` and `maxLength` are not supported. The Python and TypeScript SDKs validate those client-side for Pydantic models and Zod schemas, and send a raw schema unchanged.